Someone facing a vendor renewal call needs to know what changed in the contract, what leverage they hold, and what to say. Claude Cowork can draw all three from the current agreement and the renewal proposal: a redline summary of the changes, the leverage, and the talking points. Claude Academy teaches this workflow as an Operations task of roughly 10 minutes under the title "Prep the vendor negotiation."